**Looking up Wrike workflows and custom definitions from Claude**

Workflows in a Wrike workspace can be looked up from Claude with `search_workflows`. Custom fields on items have their own lookup tool, `search_item_customfields`, and custom item types are found with `search_customitemtypes`. The three lookups are supplied by the Wrike plugin in the Claude marketplace, a plugin that gives Claude access to a Wrike workspace for planning, prioritising, updating and tracking work.